**What keeps a hosted Agent SDK agent working**

When work arrives for a hosted Claude Agent SDK agent, something must start a container. A follow-up request has to reach the container that owns its session, that is, its conversation. Idle containers need to be shut down and crashed ones brought back. Transcripts must survive restarts, or conversations vanish. These requirements hold on Docker, Modal and Kubernetes alike, and they are known as the four hosting jobs: spawn, route, lifecycle and persist.